Curators at a museum upload photos of exhibit layouts to Claude, and the developer's screening server keeps looking for classification tags on them that never appear.

Those images get the answer `not_applicable`. In the beta file checks of Inference hooks, a Claude Enterprise feature that asks an organization's AI security server for an allow or deny verdict, `sensitivity_labels.type` in the file frame takes that value when Anthropic doesn't read Microsoft Purview labels from that kind of file, such as an image or a text file. Labels say nothing about the upload in that case, so the server should choose from the frame's other fields, and from the file's content if **Send file content** is on. Allowing every `not_applicable` file has a gap: a person can cause this answer, for example by putting a labeled Word document inside a ZIP file.